**A 400 on returning to Claude Fable 5.1**

When a conversation comes back to Claude Fable 5.1 after a turn on an older model and fails with a 400, the cause may be an edit made during that older model's request. The older model could not read the Fable 5.1 thinking blocks, so nothing tested them against the altered history at the time. Fable 5.1 reads them and finds the change. That 400 is what `prefix_mismatch_behavior` in `"error"` mode produces on the Claude API, and `"drop_block"` mode shows `prefix_binding_mismatch` instead. Both are the preserved-thinking prefix check reporting the delayed break.